**Which values go where in an MCP client's JWT assertion**

The client ID typically appears twice in the signed JWT that a Model Context Protocol (MCP) client presents to an authorization server: once as the issuer in `iss` and once as the authenticated subject in `sub`. The authorization server's issuer identifier goes alone in `aud`. Two times complete the typical set, with the issue time in `iat` and the expiration time in `exp`. Together these claims make up the JWT assertion of MCP's OAuth Client Credentials extension.